**`cost_usd` is derived from `model` × `usage`**

`cost_usd` in a `/claude-api hillclimb` loop on a Claude-powered app is worked out after the run, never by the eval runner. Each row of `results.jsonl`, the per-case results file, has its `usage` priced at the rates of its `model`. If `judge_model` and `judge_usage` are present, their cost is added. The full report viewer performs this derivation when it is on disk. Otherwise the figure is calculated row by row at reporting time, with cache writes at 1.25× the input rate. The status table's `$/run` and `spend` come from these values.